`authorization_token` is the field of an `mcp_servers` entry that carries the access token for an OAuth-protected Model Context Protocol (MCP) server. When using Claude's beta MCP connector through the Messages API, the developer obtains that token and also refreshes it:

```json
"mcp_servers": [
  {
    "type": "url",
    "url": "https://mcp.example.com/sse",
    "name": "example-mcp",
    "authorization_token": "YOUR_TOKEN"
  }
]
```